**Two of our teams share one Claude Platform workspace that has a customer-managed key. One team now wants its own key, and the other would prefer none. What are the options?**

Neither team can get that in the existing workspace, because a workspace with a customer-managed encryption key (CMEK) can't switch to a different key or drop it. On Claude Platform the route is new workspaces. Create one with the different key for the first team, create another with no key for the second, and move each team's traffic to its new workspace. The original workspace remains bound to the original key, and Anthropic can't recover the data that this key protects if you delete it in your key management service.